Subagents and teammates in Claude Code got a different effort rule in version 2.1.317. When one of them runs on a different model from the main conversation, it uses the effort level saved for that model, or that model's default. Before the change, it took the session's effort level instead. The rule applies to the case where the models differ.